`TruncatedToolInput` is a custom error class that an application defines to halt a streaming beta tool runner (Claude TypeScript SDK, `@anthropic-ai/sdk`) before it executes a cut-off tool call. Throw it when the turn contains a `tool_use` block and `stop_reason` is neither `tool_use` nor `pause_turn`, for example `max_tokens`. Truncated input can still satisfy the Zod schema, so validation does not replace this check. The error is rethrown, not retried.

```typescript
class TruncatedToolInput extends Error {}

const message = await messageStream.finalMessage();
const hasToolUse = message.content.some((b) => b.type === "tool_use");
if (hasToolUse && message.stop_reason !== "tool_use" && message.stop_reason !== "pause_turn") {
  throw new TruncatedToolInput(`tool input cut off by ${message.stop_reason}`);
}
```